Worried about "spending" a one-time coupon, the developer of a camping-gear recommender on `claude-fable-5` marks each refusal token as used after one attempt and looks for a call that confirms its status.

Neither step fits fallback credit, the Claude Platform beta (`fallback-credit-2026-07-01`) for retrying refused requests on another model. Outside message threads, a `fallback_credit_token` is stateless: the API stores nothing about it, and it allows any number of uses during its lifetime. That lifetime is 5 minutes, counted from the refusal. Afterward, a retry gets a 400 error or the reason `expired`. A token from a message thread differs, with 1 use.

No endpoint reads a token or revokes one, so the app's own record of the refusal time is what tells it how long remains. Token counting rejects the field, which must be removed from any body sent there.